**How can I check that my telemetry destination actually receives data from the Claude API?**

The Claude API has an endpoint for this: `POST /v1/organizations/telemetry_destinations/{destination_id}/test`. Put the ID of the destination you want to check in the path. The API sends one test span to that destination and reports the destination's answer back to you.

Read the verdict from the `result` object in the response body. Its `type` is `success` when the destination answered with a 2xx status, and `failure` otherwise, with the reason in `error`. The HTTP status of your own request is 200 in both cases, so check the body. Leave 10 seconds between tests of the same destination.